The habits of a mapping startup's developers include cloning over SSH, keeping satellite tiles in Git LFS, tagging each release and removing merged branches. They want to know how much of this routine an agent can take over.

Agents in self-hosted Claude Managed Agents can clone from allowed hosts and push to allowed branches, but four Git features aren't available to them:

* **SSH:** a session's repository is attached with its HTTPS URL and an access token.
* **Git LFS:** agents can't use it, which affects the tile files.
* **Tag pushes:** agents can't push release tags.
* **Branch deletion:** agents can't remove merged branches.

Tagging and cleanup stay with the developers or their existing tooling. Before attaching a repository, the startup should check it against the Git settings and limits of self-hosted Claude Managed Agents.